**Pairing session: a new engineer connects an EC2 instance to the Claude API**

*Priya is setting up Workload Identity Federation, in which an AWS workload exchanges an AWS-signed identity token for Claude API access. Tomas has done it before.*

**Priya:** Does the instance itself need anything special?

**Tomas:** Two things, and they hold equally for an EKS pod, an ECS task, or a Lambda function. It needs an attached IAM role, and it needs either the `aws` CLI or an AWS SDK available.

**Priya:** It has a role and boto3. I called STS `GetWebIdentityToken` and got `OutboundWebIdentityFederationDisabledException`.

**Tomas:** That points at the account, not the instance. **Outbound web identity federation** is an account-level flag, and AWS leaves it off by default. Open **IAM**, go to **Account settings**, and enable it. From Python, the equivalent is `boto3.client('iam').enable_outbound_web_identity_federation()`.

**Priya:** Enabled. Is the AWS side finished?

**Tomas:** That was the first of three steps. Next, the instance's IAM role has to be granted `sts:GetWebIdentityToken`. Last, you find the account's STS issuer URL, because Anthropic needs it registered.

**Priya:** I have both now. Where does the URL go?

**Tomas:** Into the Claude Console. Visit the Workload identity page at `platform.claude.com/keys/workload-identity`, click **Connect workload**, and pick the **AWS** tile.

**Priya:** Will I have to build each resource separately afterward?

**Tomas:** No. The wizard walks you through all of it and creates the resources: it registers the issuer from your URL, creates the service account, and creates the federation rule that maps your role's tokens to that service account.